**Q: I'm validating Keycloak for a self-hosted Claude Managed Agents deployment. Do I need a separate test for a token with the wrong audience?**

One Keycloak change covers the test with another audience. Each of the MCP server's client scopes has an **Audience** mapper with the server's URL in **Included Custom Audience**. Change that URL in every scope's mapper, then have your test agent call a tool in a new session. The session's deployment log must show `did not accept`.

Afterward, put the URL back in each mapper and confirm that the same call succeeds. This is one of the tests to run before the realm accepts workload authorization grants in real use. Do it while no agent is working, since the change can stop any agent.